`usage_report/messages`, a legacy Claude Admin API report, supplies same-day token counts when called with `bucket_width=1h` or `bucket_width=1m`. It trails by about 30 minutes, and a bucket shows up only after it has ended. With `1d` it stops at the last UTC midnight, as does the daily `cost_report`. That leaves `/v1/organizations/analytics/cost`, in the beta Usage and Cost Analytics API, as the sole endpoint for today's dollars, and its figures reach only as far as `data_refreshed_at`.